**Q: There are plan files in `~/.claude/plans`, but `extract_plan_from_claude_dir` returns `(None, None)`. Why?**

Check the age of the newest file. This Python helper, from the Claude Cookbook chief of staff notebook (September 2025) for Claude Agent SDK plan mode, sorts the `*.md` files in `~/.claude/plans` by modification time and reads only the most recent one. It returns `(None, None)` when the directory is missing, when it holds no plan files, or when the newest file is older than `max_age_seconds`, which defaults to 300 seconds (5 minutes).

```python
most_recent = plan_files[0]
file_age = datetime.now().timestamp() - os.path.getmtime(most_recent)
if file_age > max_age_seconds:
    return None, None
```

A fresh file also yields nothing if it lacks a valid `<plan>` block and isn't longer than `min_fallback_length` (default 500 characters). Pass a larger `max_age_seconds` to accept an older plan.